Sensor readings from a fleet of delivery bikes get summarised each night by the Claude API. The developer is choosing between sending them as JSON or as compact tables, and works out token counts by dividing character length by four. On that basis one format appears slightly cheaper.

That conclusion is unsafe, since string-length estimates are off by enough to reverse a cost comparison. Every Claude API response carries a `usage` block, and an eval should take its token counts from there. For each row of results, the runner stores four figures: input tokens, output tokens, cache-read tokens and cache-write tokens, the last two covering tokens read from and written to the prompt cache. Once both formats have been run with those counts recorded per row, the cost comparison rests on what the API reported.